`caption-enable`, `caption-language-lock` and `caption-host-disable` are the three transcription events in the Zoom Video SDK for Web whose payload is a Boolean, per the Zoom plugin's live transcription guide in Anthropic's knowledge-work-plugins repository. The first fires when captions are enabled or disabled, the second when the host locks the language, and the third when the host has disabled captions. Here the two helpers are the app's own interface code.

```javascript
client.on('caption-enable', (isEnabled) => {
  if (isEnabled) {
    showCaptionUI();
  } else {
    hideCaptionUI();
  }
});
```